After a merger, a fleet-maintenance startup learns that its software may have to move to whichever cloud the parent company picks. Its repair-log summarizer depends on Claude Fable 5, and the developer has begun sketching a rewrite around some other model in case the new cloud lacks it.

Checking availability comes first. Claude Fable 5, a legacy model that is still active, is offered on seven platforms:

- Claude API
- Amazon Bedrock
- Amazon Bedrock (bedrock-runtime)
- Claude Platform on AWS
- Claude Models on Google Cloud (Google managed)
- Claude Models on Google Cloud (Anthropic managed)
- Microsoft Foundry

If the parent company picks any of these, the summarizer can keep Claude Fable 5. The model ID does need checking, because the two Amazon Bedrock platforms use prefixed IDs while the other five use `claude-fable-5`.